**What a mistyped value does in the console's Claude Code JSON**

Mistakes in the Enterprise Admin Console's **Claude Code** JSON can fail in two directions. A deny setting given something other than a list ends up denying nothing, as in this example:

```json
{ "deniedModels": 5 }
```

A switch or group that Claude Code can't read usually falls to its strictest value. If all developers find bypass permissions mode blocked, an unreadable entry in `permissions` may be responsible, and the block lasts until the value is fixed. One such entry is `"disableBypassPermissionsMode": "allow"`.